Only some upcoming launches reach counsel's channel: those that fit the risk calibration table's "usually requires work" or "usually blocks" patterns, and those that contain a trigger keyword. Other tickets are filtered out of the list. The sorting comes from a lightweight run of the `is-this-a-problem` triage over each ticket's title and description, a step assigned to the launch-watcher agent in the product-legal plugin of Anthropic's claude-for-legal repository, which posts what remains.